**My custom tools return text full of links. How do I stop `web_fetch` from following those?**

Set `url_sources.client_tool_results` on the `web_fetch` override of your Managed Agents agent. It picks which custom tools' results supply fetchable URLs. The default is `"all"`, and `"none"` excludes them all. For a subset, pass an `only` list, which admits the named tools alone, or an `except` list, which admits every tool but those named. Each name must match a custom tool in the same `tools` array.

```json
{"name": "web_fetch", "url_sources": {"client_tool_results": "none"}}
```

The strings are short forms: `"none"` equals `{"type": "none"}` and `"all"` equals `{"type": "all"}`. Send the override in `configs` of `agent_toolset_20260401` on the Claude API's beta `POST /v1/agents` endpoint, with `anthropic-beta: managed-agents-2026-04-01`.